**Timeline of web fetch additions in the Python SDK**

Web fetch support in the Anthropic Python SDK grew over three releases in 2026. On 2026-09-10, version 1.5.0 gave the `web_fetch` tool a new error code, `content_too_large`. On 2026-09-15, version 1.6.0 extended the web fetch tool with `url_sources`. Managed Agents caught up on 2026-10-07, when version 1.12.0 gave their `web_fetch` tool config a setting with the same name, `url_sources`.